**Getting results first from Claude Code, without the narration**

Someone who wants Claude Code to open its replies with the outcome, leaving out introductory remarks and running commentary, has a built-in option for that. It does not trade away thoroughness: Claude still carries out the task as fully as before. The option sits in `/config`, under the Output style entry, and its name is "Concise". Claude Code 2.1.237 introduced it on August 20, 2026.